While prototyping a price-tracking service, a developer points the automation at the everyday browser on her laptop, with its saved passwords, company VPN, and mounted work drives. It is convenient, but whatever a hostile page talks Claude into doing would happen with all of that in reach.

Claude's browser use tool (`browser_toolset_20260801` on the Claude API) runs every call in the developer's own environment, so isolation is her job. The browser and the executor, meaning the application code that carries out Claude's tool calls, belong in a dedicated container or virtual machine with:

- minimal privileges,
- a fresh browser profile that holds no credentials,
- no access to sensitive filesystems or internal networks.

Her service also gives Claude a second tool that saves prices to files. Any tool run alongside the browser should be isolated in the same way.